**Q: MCP transport options?**

The 2026-07-28 revision of the Model Context Protocol (MCP) specification standardizes two transports, a transport being the binding that frames and delivers messages between client and server. The first is stdio, which sends newline-delimited messages over the standard streams of a subprocess launched by the client. The second is Streamable HTTP, which sends each message as an HTTP POST to a single MCP endpoint. You aren't limited to that pair: clients and servers are also permitted to implement custom transports when they have specific needs.